Claude Tag fixes a reported bug when a user replies in the report's thread, provided Claude is in the channel and the repository is connected. The reply should do three things: ask Claude to reproduce and fix the bug, name the repository, and say when to stop. A typical stopping point is once a draft PR (pull request) is open and CI passes. That condition tells Claude when the fix is finished.